**Risk detection and the inference provider**

Risk detection in self-hosted Claude Managed Agents has its own availability details, and a team planning to use it should check its inference provider against them. The inference provider is the service that answers the server's model calls, named by `inference.provider` as `anthropic` (the Claude API), `bedrock`, `vertex`, `foundry`, or `gateway` (your own model gateway).